Seconds after a new access record appears, a snow-plough routing service asks for evidence that it was committed and gets "not found." Its developer responds by marking such records as missing. That label is premature. In the Access Transparency transparency log (beta), read through the Compliance API, an inclusion proof shows that an event sits in the log under a checkpoint, which is Anthropic's signed statement committing to all entries so far. An event can be served moments before the checkpoint covering its position is published, and during that gap the proof request returns `404`. The covering checkpoint arrives shortly afterwards, so the service should wait briefly and request the proof again. Escalation is warranted only when the proof for that event is still unavailable a day later.